**We gave our analysts Cowork access, so they automatically have Claude in Chrome too, right?**

No. Claude in Chrome, the browser extension that lets Claude read, click, and navigate websites, has its own permission, separate from Claude Cowork. It doesn't inherit a user's Cowork access, so granting Cowork to your analysts doesn't grant them the extension. In Team and Enterprise organizations the two products are managed separately. Access to Claude in Chrome depends on an organization-level toggle and, for Enterprise organizations using custom roles, a per-role capability that admins grant or withhold. Whether Claude can use the extension within Cowork is a separate capability setting, and the extension still has to be deployed or installed in each user's browser.